The `name` and `description` fields in the template `SKILL.md` of the anthropics/skills GitHub repository both contain placeholders. Skills are folders of instructions, scripts and resources that teach Claude to complete specific tasks in a repeatable way, and these two fields sit in the YAML frontmatter at the top of the file:

```yaml
---
name: template-skill
description: Replace with description of the skill and when Claude should use it.
---
```

The value of `name` is `template-skill`. The text of `description` is an instruction to the author: replace it with a description of the skill and of when Claude should use it.